Reviewing her organization's Claude spending CSV, an engineering manager named Grace notices that one developer's input count is far larger than anything he could have typed. She wonders if the file is broken.

The spend report exported from Claude Team and Enterprise usage analytics has three volume columns:

- `total_requests` counts individual API calls made to Claude. Each time an app or user sends a message and gets a response, that is one request.
- `total_prompt_tokens` counts tokens consumed by the input side of each request, including system prompts, conversation history, user messages, tool definitions and so on.
- `total_completion_tokens` counts tokens Claude generated when responding, including extended thinking tokens.

The developer's `total_prompt_tokens` figure covers more than his typed messages, because history, system prompts and tool definitions count as well. Likewise, `total_completion_tokens` includes Claude's extended thinking tokens.